`scvi.model.SCVI.load_query_data` creates a query model from a pre-trained reference, initialized with the reference's weights. It takes the query data and the reference model as arguments. According to the scArches reference in the scvi-tools skill of Anthropic's bio-research plugin, the query model inherits the reference architecture and the reference encoder weights, which are frozen by default, while the decoder is fine-tuned for the query.

```python
query_model = scvi.model.SCVI.load_query_data(
    adata_query,
    reference_model
)
```